# Anatomy of an agent list item on Amazon Bedrock

When Claude Managed Agents (beta) lists agents on Amazon Bedrock through `GET /anthropic/v1/agents`, each element of the returned `data` array is a `BetaManagedAgentsBedrockAgentListItem`. The object has nine fields: `type`, `id`, `name`, `model`, `version`, `resource_arn`, `created_at`, `updated_at` and `archived_at`. The `type` is the constant `"agent"`.

Three of these fields identify the agent in different ways. The `name` is a label meant for people, such as `My First Agent`. The `id` is the unique identifier, and it conforms to this regular expression:

```
^agent_(local_)?01[1-9A-HJ-NP-Za-km-z]{22}$
```

Read from left to right, the pattern requires `agent_`, allows an optional `local_`, then requires `01` followed by 22 alphanumeric characters drawn from a set that leaves out `0`, `I`, `O` and `l`. The value `agent_011CZkYpogX7uDKUyvBTophP` is one match.

The third identifying field is `resource_arn`, an Amazon Resource Name (ARN) of up to 512 characters. It names the agent itself and should not be mistaken for the ARN of an IAM role. The value never changes, but it is not always present: an agent created without an ARN reports null.

The `model` field says which model the agent uses. It is an object, not a bare string, and in a list it is reduced to the model's `id`:

```json
"model": {
  "id": "us.anthropic.claude-sonnet-5-5"
}
```

Lifecycle state is visible in `archived_at`. It holds the date-time at which the agent was archived, and it is null for an agent that has not been archived.